**Worktree isolation in Claude Code**

Worktree isolation is a Claude Code isolation mode that runs Claude in a separate git worktree. Claude Code places that worktree under this directory:

```
.claude/worktrees/
```

In this mode, Claude's changes stay on a separate branch in a separate directory. The mode is turned on with the `-w` flag or with `isolation: worktree` in a subagent's config.